# Briefing for IT administrators: deploying Claude for Legal with Microsoft 365

**Subject.** Claude for Legal is a set of legal plugins in Anthropic's `claude-for-legal` repository. Lawyers can use its skills inside Microsoft's Office programs through the Claude for Microsoft 365 add-in.

**Where the add-in comes from.** Microsoft AppSource is the install location. Once the add-in is in place, users type `/` in the sidebar to reach skills from whichever plugins they have enabled, and connectors are available there as well. A conversation is not tied to one program, since a single thread can run across Word, Excel, PowerPoint and Outlook.

**If the organization uses its own cloud.** Some admins deploy the add-in against Vertex AI, Bedrock or an internal gateway rather than Anthropic's API. The README sends them to separate tooling called `claude-for-msft-365-install`, which sits in a different GitHub repository, anthropics/financial-services.

**Connecting the team's systems.** A connector gives Claude access to a system's data. To swap one, point the plugin's `.mcp.json` file at the team's contract lifecycle management system (CLM), document management system (DMS), e-discovery platform, launch tracker or HR information system (HRIS). According to the README, skills "fall back gracefully" when a connector isn't configured, with "no silent no-ops."

**What there is to build.** The repository has no build step, because everything in it is markdown and JSON. That includes the scheduled agents, which are markdown files under `<plugin>/agents/` carrying a cron-style schedule. A team that needs another watcher can add its own agent there.